Claude Haiku 5.5 thinking blocks come with two conditions when they are sent back to the Claude API. First, the conversation has to be append-only, meaning new turns are added and earlier ones are left unchanged, because altering an earlier turn invalidates the blocks. Second, the blocks work only in the account that produced them or in an account linked to that one. Stored conversations should therefore be replayed through the account that generated them.